**Decision guide: finding the US entries on AI in the Product Legal Currency Watch**

"Product Legal Currency Watch" is the title of `references/currency-watch.md`, which ships with the product-legal plugin in Anthropic's claude-for-legal GitHub repository. It was last verified on 2026-05-10, presents itself as current as of May 2026, and groups the law most likely to have changed since model training under four headings: children's online safety, platform and intermediary liability, FTC §5 and dark patterns, and AI transparency and synthetic content. US entries that touch AI are spread over three of those headings, so the question being asked decides where to look.

**Is the question about sharing training data without disclosing it?** Go to FTC §5 and dark patterns. The entry is FTC v. Humor Rainbow/OkCupid, from March 2026, listed as treating undisclosed training-data sharing as a §5 violation.

**Is it about a state law on disclosing training data?** Under AI transparency and synthetic content, the file names California AB 2013.

**Does it concern chatbots and minors?** The same heading names Nebraska LB 525, on chatbot disclosure to minors. These two statutes are examples only, since the file says other state AI disclosure laws exist.

**Does it concern deceptive claims or AI-generated content under FTC guidance?** The file mentions that guidance without summarizing it and marks it "Verify current."

**Is someone relying on Section 230 for AI-generated content?** Platform and intermediary liability is the heading. The file calls any such reliance contested, and because the US Supreme Court has taken Section 230 cases, it says to check the latest status.